**Questions about what survives a stopped Claude Security scan**

These answers describe `continue-scan.md`, the recipe that the Claude Security plugin for Claude Code follows when a user types `/claude-security continue the scan`. The stopped scan's run directory is called `runDir`.

*What if the scan's metadata was deleted?* Claude reads `scan-meta.json` in `runDir`. When the file is gone, it says nothing is left to continue and stops.

*What if the repository moved to another commit?* Claude names the current commit and the scanned one, and says the command works again once HEAD is back at the scanned commit. If `runDir` holds `votes.json`, the findings verified so far are kept until then, and Claude says so. When git fails, Claude relays what it printed and says the command works once git can read the repository; when Claude Code refuses the git command, it works once the user allows it.

*Does a refused resume call delete anything?* If the user, the permission mode or the classifier disallowed the call, Claude removes nothing, and the scan can be continued once the call is allowed. A run still running is left alone while Claude waits for it, a run not yet exited means retyping the command in a minute, and a missing journal means only the original session can continue. Other reasons end as "No way on". Claude follows none of the refusal's advice.

*Is there a report after "No way on"?* With `votes.json` present, earlier runs are recorded, so Claude performs the scan recipe's Delivery for that run directory and passes on the render's line about leftover candidates. Otherwise it names the report directory and says it contains no report.

*Why might the duration look long?* It includes any time the scan sat stopped, and every delivery message under this recipe must say so.